**Handover note to a new teammate: our reasoning viewer on Claude Sonnet 5.6 and Opus 5.6**

Hi Tomás,

You now own the console tool that shows Claude's thinking above its answer. It is written with the Anthropic Python SDK, and this is its core:

```python
with client.messages.stream(
    model="claude-opus-5-6",
    max_tokens=64000,
    thinking={"type": "adaptive", "display": "summarized"},
    messages=[{"role": "user", "content": "Compare these two schedules"}]
) as stream:
    for event in stream:
        if event.type == "content_block_start":
            if event.content_block.type == "thinking":
                print("\n[Thinking...]")
            elif event.content_block.type == "text":
                print("\n[Response:]")
        elif event.type == "content_block_delta":
            if event.delta.type == "thinking_delta":
                print(event.delta.thinking, end="", flush=True)
            elif event.delta.type == "text_delta":
                print(event.delta.text, end="", flush=True)
```

The headers come from the `content_block_start` branch. When a new block opens, its type tells us whether to announce reasoning or the answer.

Leave `"display": "summarized"` in place, since it is what asks for the reasoning summary that the `thinking_delta` branch prints. Users will ask why the summary does not trickle in. On Claude Opus 5.6 and Claude Sonnet 5.6, a summary is delivered only when its thinking block finishes.

Someone will also ask you to cap or switch off thinking. On Claude Opus 5.6, Claude Sonnet 5.6 and Claude Opus 5.5 neither is possible through `budget_tokens` or `disabled`: each one returns a 400 error, as adaptive is the sole setting those models accept.

If you add a model, check its generation first. Opus 4.6+, Sonnet 4.6+, Fable and Mythos 5/5.1/5.2 take `thinking: {type: "adaptive"}`. Anything older needs `thinking: {type: "enabled", budget_tokens: N}`, where N is the token budget.

Good luck,
Lena